A pilot user tells Helen, a systems administrator, that the new AWS profile name hasn't taken effect. Helen delivered it from a bootstrap server, whose address the user had entered in the local configuration.

This is expected in Claude Desktop on 3P with Amazon Bedrock. The keys `inferenceBedrockSsoRoleName`, `inferenceBedrockProfile`, `inferenceBedrockAwsDir` and `inferenceBedrockAwsCliPath` are marked "consent required". A value that a bootstrap server delivers for one of them applies only after the user approves it, unless machine-scoped device management set that server's address. The `trustBootstrapDelivery` key overrides that default.

Helen has several routes. The user can approve the value, or she can set the bootstrap server's address through machine-scoped device management. She can also set the key itself in an MDM profile, the local configuration file or the Enterprise Admin Console, where a value needs no approval.